**Typed arguments and field descriptions in TypeScript**

In a TypeScript Claude Agent SDK custom tool, you often want two things: a handler whose `args` are typed, and a note telling Claude what each argument means. Both come from the input schema passed to `tool()`, which is written in Zod. The types flow from the schema to `args`, so a `z.number()` field arrives as a `number`. The note for Claude is added with Zod's `.describe()` method.

```typescript
import { z } from "zod";

const schema = {
  latitude: z.number().describe("Latitude coordinate")
};
```